**Q: What does a polling loop for a Claude Managed Agents session look like in Python? I need to know when the agent's turn is over without streaming.**

Send your events, then list the session's events every two seconds and inspect the last one:

```python
import time

client.beta.sessions.events.send(session_id=..., events=[...])
while True:
    time.sleep(2)
    events = client.beta.sessions.events.list(session.id).data
    last = events[-1] if events else None
    if last and last.type == "session.status_terminated":
        break
    if (
        last
        and last.type == "session.status_idle"
        and last.stop_reason
        and last.stop_reason.type == "end_turn"
    ):
        break
# walk events to print agent.message text
```

The loop has two exits: the session terminated, or it went idle with a stop reason of `end_turn`. Checking `stop_reason` matters because a session also goes idle when a custom tool call needs a response. Once the loop breaks, walk `events` and read the text of the `agent.message` events.